**Picking up another project's hooks, skills and agents mid-session**

Resuming with `--resume` used to be the point at which a Claude Code session picked up a new directory's configuration after switching to it. As of the 2.1.246 release on August 25, 2026, skills, agents, hooks, project settings and the servers listed in `.mcp.json` became active as soon as the move finished, with those servers remaining behind the normal approval prompt. The command that makes the move, and that received this improvement, is `/cd`.